During a code review at a travel agency, a contractor notices that a colleague's script reads one identifier from the reply after deleting an invitation to the agency's Anthropic organization, although the reply carries two. He wonders whether they can differ and which one the script should use.

The reply is the `InviteDeleteResponse` object of Anthropic's beta organization API, and both fields hold the ID of the Invite:

```
invite_id: string
id: string
```

The `id` field is deprecated, with the note "Use `invite_id` instead; `id` always has the same value." The two fields never disagree, so a script that reads `id` gets the correct ID. The field to use is `invite_id`, however, and the contractor can recommend switching the script to it. Since the values always match, the change leaves the ID that the script sees unchanged.